**Kubernetes and Slurm compared in Binder Gauntlet's Route B**

Route B is the cluster option of Binder Gauntlet, the de novo miniprotein binder plugin in the anthropics/life-sciences repository. On either scheduler, Claude Code keeps control of the design loop as it does in Route A, the single-GPU route. The one change is that each GPU step in `steps.md` becomes a batch job that the session writes, submits, waits for and reads back. The mechanics differ by scheduler.

| | Kubernetes | Slurm |
|---|---|---|
| Where Claude Code runs | Any machine with `kubectl` and a kubeconfig context for the cluster; it needs no GPU | A login node, in a working folder on the filesystem shared with the compute nodes |
| What one step is | A copy of `gpu-job.example.yaml` with name, command and resources filled in | A short batch script under `jobs/` |
| How the session waits | `kubectl wait`, or polling `kubectl get job` | `sbatch --wait`, which returns when the step ends |
| Where the log goes | `kubectl logs` is saved under `jobs/` in the working folder | The script writes its log beside itself |

Slurm involves no file transfer, since inputs and outputs are already on the shared filesystem. The tools there sit in an environment or container that compute nodes can activate, and each script activates it on its first line. A script also names the partition, `--gres=gpu:<n>`, `--cpus-per-task`, `--mem`, `--time` and any account or QoS options that the site requires. The user should confirm the local `--gres` spelling and time format, and put the partition, extra `sbatch` options and activation line in `TOOLS.md`, the file that tells Claude how to call the tools.